**Who else might be able to call the Admin API as your organization?**

Anyone with a copy of a key's secret can, and the person who generated the key may well have kept one. That ability does not end when their Claude Enterprise membership does. So when such a person is offboarded, the Admin API keys they created should be replaced. Issue new keys first and move your integrations onto them; deleting the old keys comes last.